**Where the Linear key gets attached to Claude's requests**

Raúl, a backend developer, is curious how Claude authenticates when it files Linear tickets from his team's channel. In his own scripts he reads a key from an environment variable, so he wonders whether he must place the key somewhere in the environment where Claude works.

With Claude Tag's Linear connector, that job belongs to the Agent Proxy. The Agent Proxy injects the Linear credential at the network boundary, outside the sandbox. The key is therefore added at the point where Claude's traffic crosses onto the network, rather than inside the sandbox.

For Raúl's team, the key is supplied through the connect form. An admin pastes it into **Claude's API key** when adding Linear under **Organization settings > Claude Tag > Claude's connectors**, where **Allowed websites** is preset to `api.linear.app`, and clicks **Connect**.